**`default_config` and `configs` in the memory toolset on Amazon Bedrock**

`default_config` and `configs` are the optional fields of a `memory_toolset_20261030` entry in the Claude Managed Agents beta on Amazon Bedrock. `default_config` applies to all memory tools, and its defaults are `enabled` true and `permission_policy` `always_allow`. `configs` is an array that overrides `enabled` and `permission_policy` per tool. Each entry identifies its tool with `name`, a tool can have at most one entry, and an entry's optional `type` must equal `name`.

```json
{
  "type": "memory_toolset_20261030",
  "configs": [
    {"name": "memory_delete", "enabled": false}
  ]
}
```